**Code review question: my colleague insists every agent in Claude Managed Agents must have a system prompt and at least one tool. Will creation fail without them?**

Neither is required. An agent is the persisted, versioned configuration object that sessions reference, and `agents.create()` requires just two of its fields: `name` and `model`. In the TypeScript SDK, this call supplies all the required configuration:

```ts
const agent = await client.beta.agents.create({
  name: "Release Notes Helper",
  model: "claude-opus-5-6",
});
```

The other seven fields are optional: `system`, `tools`, `mcp_servers`, `skills`, `description`, `multiagent` and `metadata`. Your colleague may still want a `system` prompt, because that is what defines the agent's behavior, but that is a design choice.